**Self-test: calling the Managed Agents memory API from an SDK**

These five questions cover memories, the entries in a Claude Managed Agents memory store (beta). Answers follow each question.

**1. In the Python SDK, what is the first argument to `client.beta.memory_stores.memories.create()`?**

It is the memory store ID, followed by the new memory's path and text: `create(store.id, path="/preferences/formatting.md", content="Always use tabs, not spaces.")`.

**2. Does `delete()` follow the same order?**

No. Python's `retrieve()`, `update()` and `delete()` lead with the memory ID and take the store as a keyword argument: `delete(mem.id, memory_store_id=store.id)`.

**3. How do you move a memory into an archive folder?**

Call update with a new `path`, which acts as a rename:

```python
client.beta.memory_stores.memories.update(
    mem.id,
    memory_store_id=store.id,
    path="/archive/2026_q1_formatting.md",
)
```

A single update may carry `path`, `content`, or the two together, so a move and a text edit can share one request.

**4. A colleague writes `client.Beta.MemoryStores.Memories.New()`. Which language is this?**

This is Go, which creates a memory with `.New()` and fetches one with `.Get()`. C# starts from the same `client.Beta.MemoryStores.Memories` chain but names those methods `.Create()` and `.Retrieve()`. Go and C# agree on `.Update()` and on the capitalized fields `Path` and `Content`.

**5. Java and Rust both reach memories through chained method calls. How do the chains differ?**

Java writes `client.beta().memoryStores().memories()`, and Rust writes `client.beta().memory_stores().memories()`. The remaining SDKs use properties: `client.beta.memory_stores.memories` serves both Python and Ruby, TypeScript has `client.beta.memoryStores.memories`, and PHP has `$client->beta->memoryStores->memories`. All six of these languages offer `create()`, `update()` and `retrieve()` on that namespace.